**Which version and beta values go with an archive request**

Two dated header values accompany every documented curl call that archives a Managed Agents agent, whether it targets `api.anthropic.com`, Claude Platform on AWS or Google Cloud (Anthropic managed). The dates differ from each other: the version is `2026-10-21`, while the beta value ends in `2026-04-01`. Written out as headers for the beta Archive Agent endpoint (`POST /v1/agents/{agent_id}/archive`), they are:

```
anthropic-beta: managed-agents-2026-04-01
anthropic-version: 2026-10-21
```